**Claude Instant outlived Claude 1, right?**

*That's how I remember it, and I want to confirm before it goes in a postmortem about our old Claude API integration.*

Your memory is off on this one: the two families were retired together. Anthropic covered Claude 1 and Claude Instant in a single deprecation notice, which went to developers using those models on September 4, 2024. Both had the same retirement date, November 6, 2024.

For the postmortem, the notice applied to seven model IDs. Four were Claude 1 versions, `claude-1.0` through `claude-1.3`, and three were Claude Instant versions, `claude-instant-1.0` through `claude-instant-1.2`. Anthropic lists `claude-haiku-4-5-20251001` as the recommended replacement for all seven.